An executive assistant arranges trips for three directors and then gets asked about the charges, repayments and receipts that follow. He uses Navan for this work and wants to know how much of it he could handle from Claude.

The Navan plugin's listing in the Claude marketplace states its scope directly. According to the listing, users can book and manage travel. They can also query and analyze "transactions, reimbursements, cards, receipts, policies, bookings, and more." The description ends with the words "All via Claude."

For the assistant, this means the listing claims both halves of his job: arranging the trips, and answering questions about the spending and bookings afterward. He can add the plugin with the "Add to Claude" link on claude.com/marketplace/plugins/navan.